**What does OffDeal mean by "skills" for Archie?**

At OffDeal, an AI-native investment bank, "skills" are modular capabilities built for Archie, the firm's general-purpose agent on the Claude Agent SDK. Each skill is a set of self-contained instructions, and Archie can combine skills and apply them flexibly. The team adopted this approach instead of hardcoding each workflow, which had been its earlier practice. Anthropic's case study gives two examples: a buyer sourcing skill that encodes how experienced bankers look for potential acquirers, and a branded presentation skill, built by a banker, that captures the firm's design system for slide decks.